**I just verified as a teacher. What plan am I on now, and would I get more usage if my district set up its own organization?**

Verifying as an individual teacher moves your account onto the Claude for Teachers plan, which is a free Claude for Teams plan for verified educators. It carries educator-specific terms and a data processing agreement. Your usage limits are higher than those of a standard free account, enough for everyday classroom work such as lesson planning, quizzes, and parent communication.

Joining a district organization wouldn't change your allowance. Members of a district Claude for Teachers organization have the same rolling five-hour and weekly limits as an individual account.